A quality analyst is reviewing a run of the Tamberwick Home support desk, the made-up example in Anthropic's single-agent-loop-kit repository. A device log contained both warnings and errors, and he wants to know which lines the agent was told to act on.

The diagnostics subagent's prompt, `examples/support-desk/app/prompts/diagnostics.md`, answers this:

```
Fetch the device log for the serial number. Error codes that matter are on ERR lines.
WARN lines are informational.
```

The agent first retrieves the log using the device's serial number. It treats the codes on ERR lines as the significant ones and WARN lines as information, and it looks up each error code it finds. The analyst should remember that this prompt sits in `app/`, the "before" system of a router plus six subagents, which is meant for auditing with its gaps left in and should not be copied as a starting point.